Rafael runs a small catering business. His customer database login has lapsed and his ad account was never linked. He wants to know what his growth report is missing and how to get it back.

The output template of the growth-pulse skill, in Anthropic's Small Business plugin, tells Claude to name missing data once, at the bottom of the report, and say what would fix it. Its example:

```
Sources unavailable this run: HubSpot (auth expired — reconnect and funnel
conversion returns), Google Ads (not connected here — export the campaign CSV).
```

Each entry pairs the problem with a remedy. For a connector, the link between Claude and a tool, whose authorization has expired, the fix is to reconnect it. For a tool that is not connected, the fix is exporting the campaign CSV. Rafael finds every gap in one place.